**Cross-language reference: finding a session resource's ID in Claude Managed Agents**

In Claude Managed Agents (beta), a resource is something mounted in a session's sandbox, such as a GitHub repository. Every resource gets an `id`, written `ID` in C# and Go, with a value that looks like `sesrsc_01ABC...`. Updates to a resource are addressed by that value.

The `id` is available in two places. It comes back when the session is created, and it can be fetched later from `GET /v1/sessions/{session_id}/resources`. Each client exposes that endpoint under its own spelling:

| Client | Listing call |
| --- | --- |
| Go, C# | `client.Beta.Sessions.Resources.List()` |
| Java, Rust | `client.beta().sessions().resources().list()` |
| PHP | `$client->beta->sessions->resources->list()` |
| Python, TypeScript, Ruby | `client.beta.sessions.resources.list()` |
| CLI | `ant beta:sessions:resources list` |

Two operations on repository resources are open to a developer once the session exists: listing them and rotating their authorization tokens. Rotation swaps the GitHub token that the repository uses for cloning and pushing, and it happens on the running session. The Python SDK chains the two steps like this:

```python
listed = client.beta.sessions.resources.list(session.id)
repo_resource_id = listed.data[0].id

client.beta.sessions.resources.update(
    repo_resource_id,
    session_id=session.id,
    authorization_token="ghp_your_new_github_token",
)
```

The argument positions differ between the two Python calls. `list` takes the session ID as its positional argument. `update` takes the resource ID positionally and receives the session ID as the keyword `session_id`. The listing helps locate a resource but does not reveal its current token, since `authorization_token` is not echoed in API responses.